The team behind a homework-feedback product has decided to cut the connection pooler out ahead of an upgrade. Their developer has two folders of settings, one for the version serving students and one for the version to come, and isn't sure which to edit.

Edit both. When self-hosted Claude Managed Agents servers leave PgBouncer transaction mode for a direct connection before upgrading to 0.20.0, point the servers' connection string (`database.url` on Kubernetes) at the database itself in the old and the new release's files. A rollback then connects directly too.

Apply the change only to the release that's running now. Beforehand, allow 29 connections per server on Docker Compose or 58 on Kubernetes in the database and any pool, and pick a quiet time, since requests can fail. Once any restart has finished, start a session to check that the servers work.